**When Claude Code can't follow an `@`-mentioned path**

Looping symlinks are one reason Claude Code may fail to determine where an `@`-mentioned path leads, and running out of time to examine it is another. Claude is told to read the path with its file tools instead, which can work in the timeout case but is refused when the symlinks don't resolve. For an unresolvable link, repair it on disk or mention the file through a path that does resolve. The sign of this situation is the line shown where the file would have been:

```text
Referenced <path> (not read: could not be examined)
```